**Q: When my MCP App widget loads again on claude.ai, it has no election key until the tool result shows up. Can I remember the key from last time?**

On claude.ai on the web, you can. The instance ID in `hostContext.toolInfo.id` can stay the same when a widget loads again. Persist the resolved server key, the `createdAt` and `seq` values that decide which widget copy is newest, to `localStorage` keyed by that ID. On the next mount, reuse the cached key until the `toolresult` event arrives. If that event carries a key, use the event's key from then on.

Treat the cache as an optimization and not as a correctness guarantee. On Claude iOS, `toolInfo.id` is `undefined` when a stored conversation is rehydrated, so skip the cache in that case.